"Claude Models on Google Cloud" appears twice on a planning sheet for a recycling-route optimizer, and someone is about to delete one row as a duplicate. The words in parentheses show that they are two offerings with different operators.

Claude Models on Google Cloud (Anthropic managed) is operated by Anthropic. Claude Managed Agents is available through it, and it supports Messages and Token Counting requests of up to 32 MB.

Claude Models on Google Cloud (Google managed) is partner-operated, and it limits requests to 30 MB.

The optimizer's roadmap includes agents running in managed sandboxes, which points to the Anthropic managed offering. The platforms that carry Claude Managed Agents are the first-party Claude API, Amazon Bedrock, Claude Platform on AWS, and the Anthropic managed Google Cloud offering. Each platform's page gives its feature availability and current size limits.